**What does the "review" role in an EFS bucket have access to?**

*New to this. There's an IAM role ending in `-review` in the Enterprise Frontier Safeguards template. What can it touch, and could it edit the responses we put in the bucket?*

It can't edit them. The role `anthropic-efs-${RoleDigest}-review`, defined in the CloudFormation template for an Enterprise Frontier Safeguards (EFS) customer-held Amazon S3 bucket, works on four prefixes:

- Under `review-cases/`, Anthropic writes, reads and lists review cases.
- Under `review-summaries/` and `review-notices/`, Anthropic writes summaries and notices.
- Under `review-responses/`, Anthropic reads and lists the customer's responses.

Writing, changing or deleting those responses is outside the role's grants, and so is reading a transcript. Sessions with the source identity `anthropic-efs-review-removal` can list and permanently delete cases, summaries and notices.